**Q: My users sometimes want to back up a few turns when a chat goes in the wrong direction. Does the Claude Agent SDK for TypeScript have anything like an undo for the conversation itself?**

It does. Version 0.3.186 of the Claude Agent SDK for TypeScript added a control request named `rewind_conversation`, which rewinds a conversation to a previous point. The release also described it as having durable resume anchor support.

For your feature, `rewind_conversation` is the control request to send when a user chooses to go back to an earlier point in the chat. It first appeared in 0.3.186, so check that your app runs that version or a later one before you build the undo button around it.